**We're on a Claude Team plan. I assumed that turning off a connector's in-chat app was a personal preference that each employee has to set, and could reverse. Is that right?**

Personal blocking exists, but it isn't the only option. On Team and Enterprise plans, an Owner can block an interactive connector's tool, meaning a tool that opens the connected service's app inside a Claude conversation, for everyone in the organization. The Owner does this in **Organization settings > Connectors** by setting the tool to **Blocked**.

The restriction covers everyone in the organization who uses that connector, and individual users can't override it. Claude then can't use the blocked tool, so requests that used to open the app may get no answer.